A browser can't load a tunnel hostname, because such a hostname accepts connections only from Claude. For OAuth through an MCP tunnel in Claude Enterprise, the sign-in URL therefore stays public or on your corporate network and outside `tunnel.anthropic.com`, as `https://sso.example.corp/authorize` does. Claude's token call usually travels through the authorization server's route instead, to a URL like `https://auth.abc123.tunnel.anthropic.com/oauth/token`. The paths `/authorize` and `/oauth/token` are examples, so copy yours exactly as the server's metadata lists them. These two `https://` URLs fill **Authorization endpoint** and **Token endpoint** in the **Tunnel OAuth configuration** connector setting.